Same file, same category, and vulnerability line numbers within ten lines of one another: that inexpensive deterministic test can be the first pass at collapsing duplicate scanner findings, followed by a model using qualitative rules on the leftovers. The need arises because one bug often shows up at several call sites or as several symptoms. Where a harness produces a patch and a proof of concept for each finding, a team can instead see whether a single patch neutralizes other findings' proofs too. Anthropic offers both ways to deduplicate by root cause in its May 2026 guide "Using LLMs to secure source code."